A computer science student is starting his first Rivet-based Zoom integration for a class project. He faces an empty settings file and asks which values he must fill in no matter what kind of app he ends up building.

Two keys are needed in every case. The Rivet SDK environment variable reference in the partner-built Zoom plugin for Claude marks only `RIVET_CLIENT_ID` and `RIVET_CLIENT_SECRET` as always required. They hold the OAuth or product client ID and client secret that a Rivet module uses. Each remaining key is either optional or depends on a condition: receiver flows, Server-to-Server OAuth, User OAuth or a multi-module setup.

To find both values, he opens the Zoom App Marketplace, selects his app and goes to Basic Information, where Client ID and Client Secret are listed. He copies them into `.env`:

```env
RIVET_CLIENT_ID="..."
RIVET_CLIENT_SECRET="..."
```